**Q: I added a local stdio MCP server to the managed MCP servers in the Enterprise Admin Console, but it won't start in Claude Desktop on some machines. Their MDM profile has `isLocalDevMcpEnabled` set to `false`. Related?**

Yes. A device on the console's configuration still takes `isLocalDevMcpEnabled` set to `false` from a managed profile that sets keys beyond app-behavior keys, and applies it to local (stdio) servers in the console's managed MCP servers.

On those devices, the app starts such a server only if the profile's own `managedMcpServers` lists a local (stdio) server of the same name. Add an entry with a matching name to the profile. The app then uses the profile's command, arguments, and environment for that server, so make sure those values are correct in the profile.